**Which metrics should move after I stop blocking my lead agent on subagents?**

*I track four on a dashboard: completion time, quality score, tokens, and spend. I've been assuming all four shift.*

Expect one of the four to move. On coding tasks, letting the Claude Fable 5.1 lead agent keep working while its subagents run brings average time to completion down. Quality, token usage, and cost stay at similar levels, so the change is neither a savings measure nor a trade of quality for speed.

Watch the average and not individual runs. Claude Fable 5.1 still often waits for its subagents even when it's free to continue, and the reduction comes from the runs where it carries on with other work.